**Skills on the Claude Platform**

Skills are folders of instructions, scripts, and resources that Claude loads dynamically so that it performs better on specialized tasks. Every Skill is built around one core file, `SKILL.md`, which holds a packaged set of instructions. A developer uploads the Skill once and can then attach it to any `messages.create` call on the Claude API. On the API, the request must also have the code execution tool turned on, because Skills run inside that tool's container.